The Teams write tools in Claude's Microsoft 365 connector launched in September 2026. In organizations that added the connector before that launch, admins can set each Teams write tool individually in Organization settings > Connectors, within "Microsoft 365". A Teams write tool that is blocked by default doesn't turn on when the connector's default restriction is set to No restriction.